Henrik manages engineering tools at a logistics firm and keeps an inventory of what each Claude plugin brings with it. A teammate has asked for the one that handles website hosting on AWS, and Henrik needs to record its contents and how they are described.

The plugin is AWS Amplify, on the Claude marketplace at claude.com/marketplace/plugins/aws-amplify. Under the heading "What's included," its page shows an item named `aws-amplify`, labeled as a Skill. The skill's description begins: "AWS Amplify, the default for deploying or hosting any website or web app on AWS."

For the inventory, Henrik writes down the plugin name, AWS Amplify, and the skill name, `aws-amplify`, as separate fields. He records the word "default" as the skill description's own claim, noting that it is stated for any website or web app deployed or hosted on AWS.